When an order-status service slows down at night, Sana, the on-call operations engineer at a furniture retailer, likes to start with the broad picture and then look closer. She is reading about the MuleSoft plugin for Claude and wants to see which tools it offers for watching services.

According to the MuleSoft listing in the Claude marketplace, the MuleSoft MCP (Model Context Protocol) server has three monitoring tools:

```
fetch_monitoring_overview
fetch_monitoring_instance
fetch_monitoring_drill_down
```

They share the prefix `fetch_monitoring_` and end in `overview`, `instance` and `drill_down`. The listing gives only these names and does not describe their inputs or outputs. For what monitoring covers, Sana can rely on the listing's description of the Monitor feature, which tracks traffic, cost and performance across every service in a consolidated view.